The support messenger for Claude and Console accounts shares each conversation with email. Every reply from Anthropic support appears in the messenger and is also emailed to the address on the Claude account that was signed in when the conversation started. Because of that copy, the chat window can be closed at any time without a reply being missed. Answering the email continues the same conversation, so returning to the chat is unnecessary.